A principal investigator has five candidate experiments in a chat with Claude and one bare recommendation for where to begin. She wants to see what drives the ranking before she presents it at lab meeting. The Claude Academy course AI Fluency for Scientists (beta) supplies a prompt to send in that same chat:

```
Build me a prioritization model for my five experiments that I can edit. List the assumptions you are making. Let me change any assumption to see how the ranking changes.
```

This asks for a ranking she can check and edit, with its assumptions written out. She then finds one assumption that is wrong for her lab, changes it, and sees whether a different experiment comes out on top.